# How to Write a Test That Guards Claude Fable 5's Model IDs (Python)

A typo or a copied prefix in a model ID is easy to catch before deployment. Claude Fable 5 has three IDs across seven platforms, so a short unit test covers every case.

**Step 1: Record the IDs.** The dictionary keys below are labels of your own choosing, and the values are the real model IDs.

```python
FABLE_5_IDS = {
    "claude_api": "claude-fable-5",
    "claude_platform_on_aws": "claude-fable-5",
    "microsoft_foundry": "claude-fable-5",
    "google_cloud_google_managed": "claude-fable-5",
    "google_cloud_anthropic_managed": "claude-fable-5",
    "amazon_bedrock": "anthropic.claude-fable-5",
    "amazon_bedrock_runtime": "global.anthropic.claude-fable-5",
}
```

**Step 2: Assert the prefix rule.** The two Amazon Bedrock entries are the only ones with a prefix.

```python
def test_only_bedrock_is_prefixed():
    for platform, model_id in FABLE_5_IDS.items():
        if platform.startswith("amazon_bedrock"):
            assert model_id.endswith("anthropic.claude-fable-5")
        else:
            assert model_id == "claude-fable-5"

def test_bedrock_variants():
    assert FABLE_5_IDS["amazon_bedrock"] == "anthropic.claude-fable-5"
    assert FABLE_5_IDS["amazon_bedrock_runtime"] == "global.anthropic.claude-fable-5"
```

**Step 3: Watch the AWS trap.** Claude Platform on AWS and Amazon Bedrock are different platforms. The first takes the plain `claude-fable-5`, just as the Claude API, Microsoft Foundry and both variants of Claude Models on Google Cloud (Google managed and Anthropic managed) do. Amazon Bedrock adds `anthropic.` in front, and Amazon Bedrock (bedrock-runtime) adds `global.anthropic.`.

**Step 4: Keep refusals out of this test.** A classifier refusal is a separate matter from a wrong ID, and the table above does nothing for it. To deal with refusals when building on Claude Fable 5, the `fallbacks` parameter lets the request be retried on a different Claude model.